An Admin API response for an Amazon S3 bucket in the Enterprise Frontier Safeguards beta can carry a `status.type` of `active` or `available` together with `healthy` set to `false`. That pairing means the customer-owned bucket didn't pass its latest check. A script that looks only at `status.type` would miss it, because the failure has no type of its own. In the Claude Console, the combination is shown as **Failed last check**.